# Opening, correlating and closing: subscription lifecycles in MCP

SEP-2575 ("Make MCP Stateless", created 2025-06-18, status Final) introduced the `subscriptions/listen` RPC to the Model Context Protocol (MCP). A subscription is a long-lived channel on which a client receives notifications outside the context of a specific request. This passage describes the design as accepted; the current MCP specification holds the authoritative requirements.

On HTTP, a subscription begins when the client sends a `SubscriptionsListenRequest` by `POST`. The server's response is an SSE (server-sent events) stream that stays open, with the header `Content-Type: text/event-stream`. Order matters on this stream, because the first JSON-RPC message MUST be a `SubscriptionsAcknowledgedNotification`.

While a subscription is active, its notifications are tied to it by request ID: each one MUST include the ID of the listen request in `_meta`, under `io.modelcontextprotocol/subscriptionId`. Correlation by request ID is not limited to subscriptions. Other server-to-client notifications that need to be associated with a specific request follow the same pattern, and `notifications/progress`, for example, uses the originating request's ID.

A subscription has no natural completion result, and the way a client stops it depends on the transport:

| Transport | How the client stops a subscription |
| - | - |
| HTTP | It closes the SSE response stream. |
| STDIO | It sends `notifications/cancelled` referencing the listen request's ID. |

The difference comes from the channels themselves. Each HTTP request has its own response stream, so closing it is unambiguous. STDIO has one shared channel and needs an explicit message, after which the server MUST stop sending notifications for that subscription.